**Repository `allowRead` entries that Claude Code ignores**

`allowRead` entries in a repository's `.claude/settings.json` or `.claude/settings.local.json` are partly ignored for sandboxed commands when managed settings restrict repositories. Claude Code drops three kinds: network paths, paths containing a wildcard other than a trailing `/**`, and paths at or under a path denied in managed settings, `--settings` or user settings. This applies from Claude Code v2.1.285, when managed settings set `sandbox.enabled` to `true` and also set `sandbox.network.allowManagedDomainsOnly` to `true` or `sandbox.allowUnsandboxedCommands` to `false`.